The main request of a patent-search assistant carries carefully chosen reasoning settings. Its developer needs to predict what a backup model will use after a refusal.

Under the Claude API beta `server-side-fallback-2026-07-01`, a fallback attempt resolves `thinking`, `speed`, `output_config.effort`, and `output_config.task_budget` in three steps:

1. The value on the attempt's own `fallbacks` entry.
2. The request's value, provided the fallback model supports it.
3. The fallback model's default, with no error raised.

To make the backup ignore a request-level setting, the developer sets it to `null` on the entry. That skips step 2, so the model's default applies:

```json
{"model": "<permitted fallback model>", "thinking": null}
```

The exception is `max_tokens`, where `null` on an entry counts as not set.